**Q: Already getting webhooks for Enterprise Frontier Safeguards status changes. Can I delete the cron job that polls our customers' approval?**

Leave it running. Status change events for Enterprise Frontier Safeguards (EFS) are useful because they prompt you to look at a customer earlier than your next scheduled run. Some changes, however, produce no event, so a platform relying on webhooks alone would miss them.

The scheduled job should retrieve the user profile of every customer and read the `programs.efs` field, which holds that customer's EFS status. In the C# and Go SDKs the same field is named `Programs.Efs`. Treat the events as an extra trigger on top of that schedule, with polling as the check that runs regardless.